**New to MCP here. I'd love to see the real messages going back and forth when I click things in the Inspector. Which tab is that?**

Open the Protocol tab in the MCP Inspector web client. It is the transcript of the JSON-RPC messages exchanged with the server, arranged so that you can follow it: each request is paired with its response, notifications appear inline, MRTR rounds are grouped as a single conversation, and spec errors are rendered according to their class. Expanding an entry shows the full JSON-RPC exchange.

Protocol is one of three tabs that show the same traffic at different levels of detail. Network covers the HTTP layer for SSE and Streamable HTTP servers, and Console shows a stdio server's `stderr`.